**Q: About 700 files, one agent per file plus a reviewer for each, in a Managed Agents workflow run. Any cap?**

Yes. A dynamic workflow run in Claude Managed Agents (beta) has a limit of 1,000 agents. Per-item review adds about one more agent per item, so 700 files with one reader and one reviewer each comes to roughly 1,400 agents, which is over the limit.

When a job with reviews could exceed 1,000, have each agent take several items. The agent writes the workflow from its system prompt, so put the instruction there, worded for your domain:

```text
In a run, give each agent several files. Then have a second agent review every file and look for what the first one missed.
```